Zero Data Retention (ZDR) is one of two retention options for Claude API customers, and it is available only on eligible endpoints and models. The other option is Anthropic's standard 30-day retention. For Anthropic's most capable models, where safety monitoring requires it, Anthropic retains prompts and outputs for 30 days in a governed store that is automatically deleted. The serving path for those models is itself stateless.